**A style guide used one chapter at a time**

An editing assistant on the Claude API may carry a long style guide in each prompt although a typical request touches one chapter. Letting the model pull only the relevant chapter cuts that input, and the means is to place the guide behind a tool or skill. The guide should stay inline if calls usually need most of it, because a cached prefix makes it inexpensive. It should also stay if eval cases start failing on rules the model must now hunt for.